After one runaway task kept a customer waiting, an engineering lead named Darnell set very tight limits on his billing agent built on the Claude API. Now ordinary requests get cut off too, and customers see nothing at all.

Those limits are stops, meaning limits enforced from outside the model: a timeout in his code counts seconds, a turn cap in his code counts model calls, and the API's `max_tokens` caps the tokens emitted on a turn. A stop alone ends the task with no answer, so each one should sit above what healthy tasks need and catch only the runaway ones. With thinking on, `max_tokens` also covers thinking and tool calls, so a low value can end a request before any answer appears.

Darnell's application must also decide what the user sees when a stop fires, such as a partial answer, a retry, or a handoff.